# Walkthrough: moving a Claude Code task from the VS Code chat panel to a terminal

Marco started debugging a build in the chat panel of the Claude Code VS Code extension, and now he wants the `!` shell shortcut. That shortcut, like some commands, is offered only in the Claude Code command-line interface (CLI). He doesn't have to start over, because the extension and the CLI share conversation history and Claude Code settings. He already has the standalone CLI installed.

**First attempt, in an external terminal.** Marco runs `claude` from his home folder and types `/ide`, the command that connects an external terminal's CLI to VS Code. The reply is `No available IDEs detected`. That message calls for two checks: whether the extension is installed, and whether the folder where `claude` was started is open in VS Code. His extension is installed, but VS Code has his project open, not his home folder.

**Second attempt.** He changes to the project folder, where the chat panel conversation began, and runs:

```bash
claude --resume
```

He selects the conversation, types `/ide`, and picks VS Code.

**What the connection gives him.** Diffs now open in the VS Code editor, and Claude can read the errors and warnings that VS Code reports.

**The shorter route.** The next day Marco presses `` Ctrl+` `` to open VS Code's integrated terminal and runs `claude` there. Since the extension is installed, the CLI connects on its own and he skips the `/ide` step.